# Method Reference: The `batches()` Handle in the Anthropic Rust SDK

Operations on a Message Batch, a group of Claude API requests submitted together, go through one handle. Given an SDK `client`, it is obtained with:

```rust
let batches = client.messages().batches();
```

| Call | Argument | When to use it |
|---|---|---|
| `batches.create(requests).await?` | `BatchCreateRequest` values | To submit the batch |
| `batches.retrieve(&batch.id).await?` | Batch id | While the batch is unfinished |
| `batches.results(&batch.id).await?` | Batch id | After the batch has ended |
| `batches.cancel(&batch.id).await?` | Batch id | To cancel the batch |

**`create`.** Several prompts become a single batch. One way to produce the argument is to write `(id, prompt)` pairs in an array, for example `[("request-1", "Summarize Hamlet"), ("request-2", "Summarize Macbeth")]`, and call `.map` to convert each pair into a `BatchCreateRequest`.

**`retrieve`.** This returns the batch's present state. Assign the value back to the variable that `create` filled, which must be declared `let mut batch` for that reason. Repeat until the status shows that the batch is finished:

```rust
while batch.processing_status != MessageBatchProcessingStatus::Ended {
    // pause here before asking again
    batch = batches.retrieve(&batch.id).await?;
}
```

**`results`.** Once the status is `Ended`, the results are read one line at a time from a mutable binding:

```rust
let mut results = batches.results(&batch.id).await?;
while let Some(line) = results.try_next().await? {
    println!("read {}", line.custom_id);
}
```

**`cancel`.** Cancellation needs no separate object. The handle that created the batch also cancels it, given the same id.